A student writing his first integration with the Claude API has the identifier of a file that a tool generated, and he wants to fetch that file. He keeps wondering where the identifier belongs, and he has tried it as a query string and as a JSON body.

With the Claude API's Download File endpoint, the identifier goes in the URL path. The route is `GET /v1/files/{file_id}/content`, and it has a single path parameter, `file_id`. That parameter is a string holding the ID of the File. The student replaces the `{file_id}` placeholder with his value, here through a shell variable:

```bash
curl https://api.anthropic.com/v1/files/$FILE_ID/content \
    -H 'anthropic-version: 2026-10-21' \
    -H "Authorization: Bearer $ANTHROPIC_API_KEY"
```

The ID must point to a tool-generated file, for example one from the code execution tool, since no other files can be downloaded.